Reg Monitor, a Claude Managed Agent template in Anthropic's claude-for-legal repository, writes digests of regulatory changes, and its README warns that "Digest items are screened leads, not legal conclusions." The materiality filter applies a configurable threshold rather than legal judgment. A change classed as "informational" may still be material to the business, and one flagged "material" may turn out not to apply. The README says to review every digest, and that a licensed attorney decides whether an item requires action, disclosure, policy change or escalation.